**Malformed workbooks in Anthropic's xlsx skill**

"Nothing mends a malformed workbook" is a warning in Anthropic's xlsx skill about files written with openpyxl. Mistakes in structure are saved exactly as written. The skill names these examples:

- a number format with an unclosed quote, such as `'0.00 "USD'`
- a defined name that starts with `=`
- table headers that are duplicated or empty

Excel may offer to repair a file that contains any of them.